Replies that get longer after a configuration change on the Claude API can have a specific cause: the model is now reasoning in the text that the user sees. This happens with some Claude models when thinking is turned off. A developer comparing runs with and without thinking watches the output token count as well as the elapsed time, since that count shows whether reasoning disappeared or simply moved into the answer.